**Q: Claude normally asks before using my connector's tools, so clicking around in the connector's embedded app is safe, right? Nothing changes until I approve a prompt?**

That's not how it works. The app that an interactive connector displays in a Claude conversation can use its own connector's tools without any prompt, for example when you select something in it. It does so within the access you allowed when you connected the connector.

The change can happen in the connected service immediately. Your approval settings decide when Claude asks before Claude uses a tool, and an action that the app starts is a separate case. Treat the app's buttons the way you would treat them on the service's own site, and check what a button does before you select it.